A cleanup step that strips everything but text from a reply may seem harmless when storing chat history. In the Claude Messages API it breaks a rule during tool use, where two kinds of blocks must be returned as they arrived: `thinking` and `tool_use`. Both can appear in a response's array of blocks. The approach that satisfies the rule is to take the response's `content` whole, keep it unchanged, and add it to `messages` as an `assistant` message.